`client.messages.create` is the Anthropic Python SDK call that sends a ticket classification prompt to Claude in the ticket routing example. The example creates a client, sets Claude Haiku 5.5 as the default model, and passes the prompt as a single user message with `max_tokens=2048`, `low` effort and streaming off. Here `classification_prompt` is the prompt string containing the ticket text.

```python
client = anthropic.Anthropic()
DEFAULT_MODEL = "claude-haiku-5-5"

message = client.messages.create(
    model=DEFAULT_MODEL,
    max_tokens=2048,
    output_config={"effort": "low"},
    messages=[{"role": "user", "content": classification_prompt}],
    stream=False,
)
```